Native deprecation markers differ by language: Go has the `Deprecated:` doc convention, TypeScript has `@deprecated` JSDoc, .NET has `[Obsolete]`, and Java has `@Deprecated`. After the Model Context Protocol (MCP) revision that deprecates a feature is released as Current, such a marker must appear on the matching API in the SDK's next release, citing the earliest removal date and the deprecation Specification Enhancement Proposal (SEP) if the mechanism allows. This requirement binds Tier 1 MCP SDKs.